# Decision guide: fix a Claude Code plugin dependency error locally or upstream?

A Claude Code plugin can declare other plugins as dependencies, with version ranges. Some dependency errors are resolved on your machine, and others may call for a change from an author.

**Resolved on your machine**

- `Dependency "<dep>" is disabled`: the dependency is installed but switched off. Enable it, or uninstall the plugin that needs it.
- `Requires "<dep>" <range>, installed <version>`: your installed version falls outside the declared range. Update the dependency to a version inside the range, or uninstall the plugin.
- `Dependency "<dep>" (required by <plugin>) is in marketplace "<marketplace>", which is not in the allowlist`: the dependency comes from a different marketplace (a catalog of plugins), and cross-marketplace resolution is off by default. Install it yourself in your shell with `claude plugin install <dep>@<marketplace>`, adding the `--scope` you're installing the plugin at, then retry.

**Resolved locally or upstream**

- `<Plugin or Dependency> "<name>" has conflicting version requirements`: no single version meets every range that pins it, and the message lists those ranges. Uninstall or update one of the conflicting plugins, or ask the upstream author to widen its constraint.

**Resolved in the range or the tags**

- `... has version requirements too complex to intersect` or `has an invalid version requirement`: a range isn't valid semver, or the combined ranges can't be intersected. Correct the invalid range or simplify long `||` chains.
- `... has no git tag satisfying <range>`: the dependency's repository holds no `<name>--v*` tag within the range. Confirm that the upstream tags its releases that way, or relax the range.